**An open-ended query that stops well before today**

Suppose a script asks for Claude usage from a date two months back and supplies no end. The results cover 31 days from that start and go no further, because one request spans at most 31 days. Had the start been ten days ago, the range would run to the current time. Both outcomes come from the default for `ending_at` in the Usage and Cost Analytics API (beta). Different limits on range, time bucket, and `ending_at` govern queries grouped by claude.ai project or project tag.